**400 from the Claude transparency log inclusion endpoint. Why?**

Look at `leaf_index`, the event's position in the log. `GET /v1/compliance/transparency_log/inclusion`, part of the beta Access Transparency log on the Compliance API, answers `400` when that parameter is missing or is anything other than a non-negative integer. A value such as `-1` triggers it, while `0` is a valid form. Send the `transparency_log_leaf_index` that the Activity Feed served on the event, as in `?leaf_index=41`. A well-formed index that the latest checkpoint does not cover produces `404` instead.